Terminal or browser: a developer looking at a Claude Managed Agents session that already exists can pick either, and the same `ant` CLI subcommand provides both. For a view inside the shell, the command is `ant beta:sessions connect sesn_011CZkZAtmR3yMPDzynEDxu7`. For the Console's session viewer running from a local server, it is `ant beta:sessions connect sesn_011CZkZAtmR3yMPDzynEDxu7 --web`. In each case the session's ID is the sole argument.